Mei-Ling logs her team's automated Claude Code runs and finds the log confusing. When Claude hands part of a task to a helper agent, the helper's activity is mixed in with the main conversation, and she has been guessing who did what from timestamps.

In the `stream-json` output of `claude -p`, messages from subagents, and from skills that run in a subagent, appear as ordinary `assistant` and `user` messages. The `parent_tool_use_id` field on each one says which run it belongs to. Messages from the main conversation carry `null` in that field.

This filter keeps only the delegated work:

```bash
claude -p "Summarize this project" --output-format stream-json --verbose --include-partial-messages | \
  jq 'select((.type == "assistant" or .type == "user") and .parent_tool_use_id != null)'
```

Grouping those messages by the value of `parent_tool_use_id` gives Mei-Ling one log per run.